Tomasz leads a firmware team and is writing a server that gives an AI coding assistant context from the team's Git repository. He is about to invent a prefix such as `repo://` for the addresses, and he first checks whether an established one exists.

One does. The Model Context Protocol (MCP) lets a server expose resources, which are pieces of data shared with clients as context for language models, each uniquely identified by a URI. Among the standard URI schemes in specification version 2026-07-28, `git://` is the one for Git version control integration. The other two are `https://`, for web resources that the client can load by itself, and `file://`, for resources that behave like a filesystem.

Tomasz therefore starts the `uri` of his Git resources with `git://`. A custom scheme would still be allowed, because the standard list is not exhaustive, but Git already has its own entry.